The multi-turn loop in the Claude Messages API has two append steps between requests. First, the previous response's `content` goes into `messages`, unchanged, as a message with the `assistant` role. Second, the next `user` message goes after it. In the Anthropic Python SDK:

```python
client = anthropic.Anthropic()
messages = [{"role": "user", "content": "Hello, Claude"}]
message = client.messages.create(
    model="claude-opus-5-6", max_tokens=1024, messages=messages
)

messages.append({"role": "assistant", "content": message.content})
messages.append({"role": "user", "content": "Can you describe LLMs to me?"})
message = client.messages.create(
    model="claude-opus-5-6", max_tokens=1024, messages=messages
)
```

The second call sends all three messages.